**Avoiding needless config rewrites in `claude -p` and SDK apps**

SDK apps and `claude -p` commands are the unattended ways of running Claude Code that the changelog names, and they used to rewrite one file each time they ran, even if its contents were unchanged. Release 2.1.318 put an end to those repeated writes when there is nothing new to save. The file in question is `~/.claude.json`.